The final quiz of Teaching AI Fluency, a course on Claude Academy, is made up of 12 questions. To pass it, a learner needs a score of 80% or higher. The questions go back over the material of the course, and a passing result adds the course's completion badge to the learner's account.